Reselling Claude API access to developers, such as through a gateway, makes those developers the reseller's end customers: customers who use Claude through another organization's product or platform. Anthropic ties each request to the organization that calls the API, so the developers' traffic arrives under the reseller. If the reseller has no user profiles, a single developer's usage can lead to a restriction or a ban on the whole reselling organization. With a user profile per developer, that action can apply to one profile instead.